An accountant at a startup is given a model with extra tabs named "WC", "PP&E" and "DTA", and he can't find any tab for borrowings. He wonders what these sheets do and whether something is missing.

The 3-statement-model skill from Anthropic's anthropics/financial-services repository lists common names for supporting schedules:

- WC or Working Capital: the Working Capital Schedule.
- DA, D&A, Depreciation or PP&E: the Depreciation & Amortization Schedule.
- Debt or Debt Schedule: the Debt Schedule.
- NOL, Tax or DTA: the Net Operating Loss Schedule.

His "WC" tab would typically be the Working Capital Schedule, "PP&E" the Depreciation & Amortization Schedule, and "DTA" the Net Operating Loss Schedule. The absence of a debt tab is not necessarily an error, because the skill notes that not all templates include every schedule.